**What validate_asm.py checks**

`validate_asm.py`, the validator in the `instrument-data-to-allotrope` skill of Anthropic's bio-research plugin, checks six things in Allotrope Simple Model (ASM) output:

- Correct technique selection, such as multi-analyte profiling versus plate reader
- Field naming conventions (space-separated, not hyphenated)
- Traceability of calculated data through `data-source-aggregate-document`
- Unique identifiers for measurements and calculated values
- Presence of required metadata
- Valid units and sample roles, with soft validation for unknown values